# Side by side: pre-built and custom skills in Claude Managed Agents

An agent in Claude Managed Agents (beta) can have two kinds of skill attached through its `skills` array. A skill is a reusable, filesystem-based package of domain expertise. The two kinds differ in who writes them and in how they are identified.

| | Pre-built Anthropic skill | Custom skill |
| --- | --- | --- |
| Author | Anthropic | You |
| Purpose | Common document tasks | The workflow or domain knowledge you write |
| Preparation | None, since it already exists in every workspace | Upload a directory holding `SKILL.md` and any supporting files |
| `type` value | `anthropic` | `custom` |
| `skill_id` value | Short name: `pptx`, `xlsx`, `docx` or `pdf` | The `skill_*` ID returned at creation |
| `version` | Optional, defaults to `latest` | Optional, defaults to `latest` |

The four short names stand for PowerPoint, Excel, Word and PDF handling, in that order. When the job is one of those document tasks, the pre-built skill can be attached immediately.

A custom skill takes one more step. Its directory goes to your workspace either as a zip archive or as individual files, and the upload is sent straight to the Skills API. The Files API plays no part in it. Once the skill exists, you can list, retrieve, delete and version it, and the Create Skill API reference gives the complete request and response schemas for the creation call. Amazon Bedrock is an exception to this upload route, because agents there get skills from folders without the Skills API.

Versioning works identically for both kinds. The entry `{"type": "anthropic", "skill_id": "xlsx"}` has no `version`, so it uses the latest Excel skill. Setting `version` to a specific version pins either kind of skill.